An inventory assistant for a warehouse reaches Claude through Amazon Bedrock (bedrock-runtime). Its developer wants to condense the start of long stock-count conversations while leaving the last few exchanges untouched, and he is unsure which API to call and where the beta opt-in belongs.

Keep-tail compaction covers the need. He sends only the older turns with `"compaction": { "type": "summarize" }`, receives a summary block, and puts that block ahead of the turns he kept verbatim. The feature is in beta, and Claude Sonnet 5.6 is among the models supported on this platform.

On Amazon Bedrock (bedrock-runtime), keep-tail compaction is available through the InvokeModel API. The beta, `compact-2026-09-04`, is sent in the request body. Both calls need it: the one that asks for the summary and the one that continues the conversation from the block.